A podcast producer is tired of the prompt that appears when Claude wants to touch her episode planner. She is tempted to press whichever button makes it stop.

That prompt is a tool approval request. Her planner is attached through a custom connector, which links Claude to a remote MCP (Model Context Protocol) server, and the server's tools may read, create, modify or delete data in the connected app. She should review each approval request carefully and click "Allow always" only when she trusts both the server and that specific tool to run unsupervised. A schedule lookup on a server from the planner's own maker might meet that bar for her. A tool that deletes episodes, or any tool on a server she barely knows, is one where she keeps reading the requests.